**Outcomes are unavailable on self-hosted Claude Managed Agents**

Outcomes are the hosted Managed Agents feature in which a grader checks an agent's work against a rubric. A self-hosted Claude Managed Agents server doesn't offer them, and it answers a `user.define_outcome` event with a `400` error. State the task in a `user.message` event instead, as this Python SDK call does for an existing session:

```python
client.beta.sessions.events.send(
    session_id,
    events=[
        {
            "type": "user.message",
            "content": [
                {"type": "text", "text": "List the files in the working directory."}
            ],
        },
    ],
)
```